After someone replaced the secret behind the company's MCP tunnel, a site reliability engineer updates his inventory script. He assumes the logged token id is the one being retired, and his script marks the working token as dead.

He is misreading the `tunnel_token_rotated` activity from the Claude Compliance API feed, `GET /v1/compliance/activities`. This activity records that the Cloudflare connector secret for a tunnel was rotated. It has required `tunnel_id` and `tunnel_token_id` fields and an optional, nullable `reason`. The `tunnel_token_id` is the id of the newly issued token. The rotation invalidates the previous token, and that token's id is not recorded in the activity, so he needs his own record of it:

```python
# activity: one parsed item from the response's data array
retired = current_token.get(activity["tunnel_id"])  # from his own records
current_token[activity["tunnel_id"]] = activity["tunnel_token_id"]
```